**I use Claude in my browser. I was under the impression that hooking it up to Benchling wouldn't be possible there. Is that right?**

No, the browser is fine. The Benchling connector is a remote connector, and for that reason it works in Claude on the web. You connect it from Customize → Connectors and sign in with your Benchling account. After that, Claude on the web can pull data directly from your Benchling workspace, including electronic lab notebooks, experimental protocols, and study data, for tasks such as comparing two preclinical studies.